Two employees left Grace's catering business, and she promptly took them off the company's Claude Team plan. Checking the accounts afterward, she sees no money returned.

Removing a member from a Claude Team plan does not trigger an immediate credit or refund. The seat stays in the plan and becomes available to assign to another member, which suits Grace if she hires replacements.

If she wants a lower bill instead, she has to reduce the plan's total seat allocation. As an Owner or Primary Owner, she opens Organization settings > Organization and access, clicks "Manage" under Total seats, then "Add or change seats," clicks the "-" next to the seat type, and completes "Next," the confirmation box and "Confirm & purchase." The reduction applies at the next renewal (the annual renewal date for annual plans), with no prorated refund on submission.